To attach the same Claude Tag bundles in every Slack channel Claude is in whose name fits a pattern, an Owner of the Claude organization can put those bundles on the pattern's row; only that role may change patterns or the bundles on them. Bundles are optional, since Claude joins matching channels either way, and a row left without any shows the label **Auto-join only**. These one-pattern rows are created with **Add pattern** in the **Auto-join channels** table.